**Q: A client sent me a snapshot of a kitchen she loves, plus a link to a vinyl floor she wants options for. I'm guessing the Flume plugin for Claude only works if I already know exact product names?**

No, a product name is only one of the starting points. The Flume plugin for Claude can also begin from a photo or a link. Given a photo, it finds tile and vinyl flooring products that look like it, and given a photo of a room, it can find the tiles in that room. Given a pasted product link or a product name, it finds alternatives to that product. The kitchen snapshot and the vinyl link are therefore both usable inputs, provided the project is in the US.